Two decisions stay with people at a law school clinic after intake. Taking the case rests on the student's analysis and the professor's judgment. Whether the clinic handles or refers an issue from another practice area is the professor's call, so each such flag is marked uncertain on that point. The summary's stated job is to structure what the client said so the student can spend time on analysis instead of the write-up. Both limits are written into the summary template of `/legal-clinic:client-intake` in Anthropic's claude-for-legal legal-clinic plugin.